**I wrote a Claude Code plugin with a hook. On a machine where the plugin sits under a folder with a space in its name, the error shows the path chopped off right at the space. What did I do wrong?**

The `${CLAUDE_PLUGIN_ROOT}` variable in your hook's shell-form command is unquoted. Wrap it in double quotes, as `"${CLAUDE_PLUGIN_ROOT}"`, or write the hook in exec form instead. The same fix applies whether the truncated path appears under a `hook failed` notice or in the message from a hook that blocked a tool call or prompt.

To locate the unquoted variable, validate the plugin's directory from your shell and look for the quoting warning:

```shell
claude plugin validate <plugin-directory>
```